**Q: I assumed thinking was off for Opus 4.5 in Claude Code unless I turned it on. Did that change at some point?**

It changed in Claude Code 2.0.67, released December 12, 2025. That version enabled thinking mode by default for Opus 4.5 and moved thinking mode configuration to `/config`.

Two more changes came with 2.0.67. The `/permissions` command gained search, with `/` as the keyboard shortcut for filtering rules by tool name. The `/doctor` command started showing the reason why the autoupdater is disabled, which makes it the place to look when automatic updates are off and you don't know the cause.